**In Java, is it `client.beta().agents()` for Claude Managed Agents on Amazon Bedrock? My PHP colleague's code has no "bedrock" in the path, so I guessed mine wouldn't either.**

Java needs an extra level: `client.beta().bedrock().agents()`. Go has one too, as in `client.Beta.Bedrock.Agents`. Your colleague's code is also right, since PHP uses `$client->beta->agents` and C# uses `client.Beta.Agents`, both without a Bedrock level. Sessions and memory stores follow the same split.

To see the fields of each request, look at the parameter types that these resources have. Creating an agent uses `BedrockAgentCreateParams`, which in Java is `com.anthropic.models.beta.bedrock.agents.BedrockAgentCreateParams`. Go names it `anthropic.BetaBedrockAgentNewParams`. Claude Managed Agents is a beta on Amazon Bedrock.